# Decision Guide: Where Does `always_ask` Still Need to Go?

In Claude Managed Agents on Amazon Bedrock (beta), the permission policy `{"type": "always_ask"}` makes each tool call wait for a person's approval. Which changes you need depends on how the agent is defined and how its sessions begin.

**Is the agent new?** Set the policy in the create request, both in the toolset's `default_config.permission_policy` and on every per-tool `configs` entry that names a different policy.

**Does the agent already exist?** Read it, then update the toolset and each entry that shows another policy. Changing the toolset default alone is not enough, because entries that you read and send back retain their own policy. Read the agent a second time and update any entry that still differs. Each update replaces `tools`, so send all that you want kept.

**Do sessions override the agent's tools?** The override takes the place of the agent's tools, so the agent update doesn't reach those sessions. Put `always_ask` in the override as well.

**Do new sessions name an older agent version?** They miss the update too. Review the code that starts them.

**Does a coordinator list the agent?** A coordinator is an agent of the `coordinator` multiagent type. Update it to name the new version, sending its complete agent list because the update replaces that list. Preserve `version` on the other entries, or they move to their agents' latest versions.

**Are the tools served by an AgentCore Gateway?** An entry for an MCP tool applies only with the tool's exact name. Compare entry names with the gateway's tool list, and do so again each time its targets or tools change.